`client_aborted` is a `reason` on messages whose `provenance.type` is `content_unavailable` in the Compliance API's local session messages endpoint (GET `/v1/compliance/apps/sessions/local/{local_session_id}/messages`). It reports that the client closed the connection or cancelled the request before the response completed, so the response for that turn was not captured. Only assistant-role turns carry it. Any partial output that had already streamed to the client is left out of the transcript.